`BetaManagedAgentsPermissionPolicy::auto()` produces the `auto` permission policy for Claude Managed Agents (beta) in the Anthropic Rust SDK. To make it the default for the agent toolset, pass it to `.permission_policy(...)` on a `BetaManagedAgentsAgentToolsetDefaultConfigParams`, and give that value to the toolset's `.default_config(...)`. These types are imported from `anthropic::types::beta::agents`.

```rust
let toolset = BetaManagedAgentsAgentToolset20260401Params::new()
    .default_config(
        BetaManagedAgentsAgentToolsetDefaultConfigParams::new()
            .permission_policy(BetaManagedAgentsPermissionPolicy::auto()),
    );
```